**Asked by a product manager:** Our Claude Sonnet 5 coding assistant stops to check with the user constantly. Engineering wants an auto mode. Is there a technical case for it beyond convenience?

**Answer:** There is. Token usage and behavior can differ between autonomous, asynchronous coding agents that work from a single user turn and interactive, synchronous agents with multiple user turns. To maximize both performance and token efficiency in a coding product on Claude Sonnet 5, add autonomous features such as an auto mode and reduce the number of human interactions your users must provide. Pair that with `xhigh` or `high` effort. With fewer check-ins, the first human turn matters more, so it should specify the task, intent, and relevant constraints upfront.